**Building a subagent's stream URL without a wrong path**

A natural guess when streaming one thread of a Claude Managed Agents (beta) session is to reuse the session's suffix and request `/threads/{thread_id}/events/stream`. That route is not an endpoint, and a wrong stream path produces a 404. The `events` segment belongs solely to the session-level `/events/stream`. Leave it out and put `stream` directly after the thread ID, which gives the session thread stream:

```text
GET /v1/sessions/{session_id}/threads/{thread_id}/stream
```